**Comparison: orthogonal axes and the flat i2b2 2010 label**

Anthropic's clinical-note-extract skill, in the anthropics/healthcare repository, works with two ways of stating how a clinical finding relates to a patient.

**The three-axis form.** Findings are recorded on `presence`, `temporality` and `experiencer`. This is the ConText orthogonal-axes model (Harkema, Dowling, Thornblade and Chapman, *J Biomed Inform*, 2009) as operationalized in the ShARe/SHARPn schema (Mowery et al., CLEF 2014; Elhadad et al., SemEval-2015 Task 14). The axes are independent, so none outranks another and nothing is dropped. "mother denied prior MI" keeps all three of its signals: `{presence: absent, temporality: historical, experiencer: family_member}`.

**The flat form.** The i2b2/n2c2 2010 assertion task (Uzuner, South, Shen and DuVall, *JAMIA*, 2011) uses one 6-class label. The skill derives that label for benchmark scoring through a deterministic sequence of tests. A non-patient experiencer gives `associated_with_someone_else`. Failing that, `hypothetical` temporality gives `hypothetical`, then `absent` presence gives `absent`, then `possible` presence gives `possible`, and anything left is `present`.

| note text | three axes | projected label |
|---|---|---|
| "mother denied prior MI" | absent, historical, family_member | `associated_with_someone_else` |
| "Rule out PE." | present, hypothetical, patient | `hypothetical` |
| "History of DVT in 2018." | present, historical, patient | `present` |

"Monitor for GI bleed." and "for DVT prophylaxis" share the coding of "Rule out PE." and project the same way. The last row shows a gap in the flat scheme: i2b2 has no class for `historical`, so the other axes decide whether a past finding becomes `present`, `absent` or `possible`.